Half the entries are missing from the action log of a comic-book shop's stock assistant. It edits files with built-in tools, queries a distributor through a connected server, and calls a pricing function in the shop's own code, but the logger watches only one kind of event.

In Claude Managed Agents, three event types report the outcome of a permission check in `evaluated_permission`:

- `agent.tool_use`
- `agent.mcp_tool_use`, for tools exposed by connected MCP servers
- `agent.custom_tool_use`, for custom tools that your application runs

The logger should handle all three. They carry the field under any permission policy, so tools set to `always_allow` or `always_ask` report it just as tools set to `auto` do. The value is `"allow"`, `"ask"` or `"deny"`. One exception needs handling: some `agent.custom_tool_use` events have no `evaluated_permission`, so the code must treat the field as optional on that type.